What a response to a privacy request says, withholds or omits is open to a regulator's review, and misstatements turn into enforcement exposure. A user configured as Non-lawyer must therefore explicitly confirm attorney review before a letter goes out. If none has happened, the user receives a one-page summary to bring to counsel, listing the right invoked, applicable regimes, located data, withheld items with their exemptions, identity verification posture, response deadline and three questions, along with a pointer to the professional regulator's referral service. The gate is built into `dsar-response`, the Data Subject Access Request skill in Anthropic's privacy-legal plugin.